**Q: Cleanup PR time. We removed the code execution tool from our Claude API agent and kept only the web tools. Safe to delete the container-tracking code from our manual loop?**

Leave it in. Declaring the code execution tool is only one way to get a `container` in a response. The web tools have a feature called dynamic filtering that also runs through code execution, and it produces a container as well. An agent whose `tools` array holds nothing but web tools can therefore still receive one.

The rule for a manual loop stays the same: once a response carries a `container`, send the last `container.id` you received as `container` on each later request. Without that ID, a turn resumed after `pause_turn` runs in a new container and loses the files written before the pause.